**Claude Opus 5.6 versus Claude Opus 5.5 for prompt authors**

*Opus 5.5 to Opus 5.6: what prompting differences?*

Anthropic's guide "Prompting Claude Opus 5.6" compares the model with Claude Opus 5.5 and names five areas: effort, research and long agent tasks, progress updates, the detail and length of written work, and safeguard refusals. If your application has Claude Opus 5.6 produce documents, the material on the detail and length of written work is the relevant part. For an agent that runs extended research, look at research and long agent tasks along with progress updates. Differences in the API itself between models are described separately, in "Migration guides".